When measured Claude API usage shows models that a project's code never calls, or a volume far from what the code suggests, the numbers may include other traffic. Other projects on a shared API key, Claude Code and Console use can all be in the total. Cost work should target what the project itself spends, so compare the report with the code before relying on it. The blend arises because the Usage and Cost Analytics API reports on the entire organization.